**Why Claude Code won't apply an unchecked switch to the Default model**

Your organization's managed settings decide which models Claude Code may use. If those settings are unreadable when you run `/model default` or choose the Default row in `/model`, Claude Code declines the change instead of making it without the check, and the model in use stays as it was. A restart is the first fix to try, and a repeated failure calls for your administrator to look at the managed settings. The error begins `Can't switch to the default model` and gives this reason: `Claude Code couldn't read your organization's managed settings to check which models they allow`.